The Claude Team plan for scientists is an Anthropic program that offers Claude at a discounted starting rate to scientists who work at academic and nonprofit research institutions anywhere in the world. Several conditions come with the offer. Availability is limited, so the promotional pricing is not guaranteed to any applicant, and the final price is confirmed only after verification at sign-up. Anthropic's terms for the program also apply.